Suppose a `send_email` tool fails in the middle of a run, and you would rather end the run or handle the failure in your own code than pass it along to Claude. An agent on the Claude SDK tool runner (beta, the automated agentic loop) can do so without moving to a manual loop. Examine the tool result before it is sent back by calling `generate_tool_call_response()`, or `generateToolResponse()` in SDKs that use that spelling.